**Getting a stalled agent session moving again today**

A Claude Sonnet 5.6 agent session halts with "The block is bound to a different conversation" after its tool list was changed midway. To resume it, the developer can delete the affected thinking blocks and try a single time more. The alternative is a resend under a Claude API beta, `thinking-binding-controls-2026-08-01`, with one field added:

```
thinking.block_binding.prefix_mismatch_behavior: "drop_block"
```

Whichever route is taken, follow-up work remains, because the agent's request-building code must quit altering past turns, the system prompt and the tools. These are the two recoveries for the 400 raised by the history-editing check.